**SSE keepalive versus `ping` in SEP-2260**

SEP-2260 (2026-02-16) gives guidance for Model Context Protocol (MCP) implementations that use the Streamable HTTP transport. To maintain an idle connection, they SHOULD prefer transport-level SSE keepalive mechanisms. The MCP `ping` message is still available, and the proposal keeps it for protocol-level responsiveness checks. The keepalive preference is a SHOULD recommendation, not a MUST.